An AI agent that needs to work with Harness for CI/CD, or to reach its code repositories and pull requests, needs a connection to the platform, as does one dealing with Harness services, environments, or feature flags. In the Claude plugin marketplace, the listing that offers this connection for all six of those areas is the Harness MCP Server.